**Untangling a draft-and-critique script**

Tomasz, a backend developer, has a single long Python script that asks Claude for SQL queries, asks again for a critique, and slices the replies apart with string searches. It has become hard to change.

The evaluator-optimizer recipe in the Claude Cookbook (December 2024), where one LLM call generates and another gives feedback in a loop, offers a cleaner layout. It consists of three Python functions. `generate` produces or improves a solution, `evaluate` judges it, and `loop` alternates the two until the evaluator outputs PASS.

Two helpers come from the recipe's `util` module. `llm_call` sends a prompt to the model, and `extract_xml` pulls the content of a named XML tag out of the response:

```python
from util import extract_xml, llm_call

response = llm_call(full_prompt)
result = extract_xml(response, "response")
```

Tomasz can replace his string searches with `extract_xml`, provided his prompts ask for tagged output.